**Verbatim turns after a summary**

"Verbatim turns after a summary" refers to original turns that a harness replays unchanged following the summary it wrote of earlier history. When auditing client-side summarization in a Claude API integration for preserved thinking, on models such as Claude Mythos 5.2, record whether any such turns exist. The migration has more than one fix recipe for summarized history, and this detail decides which of them applies.